**New to this. In the Small Business plugin's 1099 example, who counts as needing a 1099-NEC, and does my shipping company get one?**

The worked example for tax year 2024 in the tax-season-organizer skill, part of Anthropic's Small Business plugin, treats Form 1099-NEC as required for contractors paid USD 600 or more for services. Its summary states the rule as "Require 1099-NEC (≥USD 600 for services)."

The shipping vendor in the sample data, FedEx, was paid USD 320 and is marked not required. The example gives two reasons: the amount is below the threshold, and the payment is for goods or shipping, which it notes as exempt. These figures describe the example's 2024 scenario, and the plugin does not provide tax advice, so an accountant should review a real list.